Trade secret misappropriation (DTSA / UTSA) is templated in the claim-chart skill of Anthropic's claude-for-legal repository on 18 U.S.C. § 1836 and UTSA § 1. The baseline has three elements. The information qualifies as a trade secret, meaning it is not generally known and derives economic value from not being generally known. The owner took reasonable measures to maintain secrecy. And there was misappropriation: acquisition by improper means, or disclosure or use in breach of a duty to maintain secrecy. The jurisdiction's controlling law overrides this list.